An operations analyst is setting up a script that will pull his team's to-do list out of Zoom. He has a path, `/tasks/items`, but no host to put in front of it, and he also wants the full machine-readable specification to load into his tooling.

Both answers appear in the Tasks reference of the Zoom plugin, a partner-built plugin in Anthropic's knowledge-work-plugins repository. The base URL for the Zoom Tasks API is `https://api.zoom.us/v2`, and every endpoint path is appended to it. Listing tasks therefore means calling:

```
GET https://api.zoom.us/v2/tasks/items
```

The canonical OpenAPI JSON, the official description of the Tasks endpoints, is published at https://developers.zoom.us/api-hub/tasks/methods/endpoints.json. For authentication details, the same reference points to a separate file, `authentication.md`, in the plugin's references folder.